Bloom Security is an endpoint security platform that gives security teams visibility and governance over every AI tool, plugin, and MCP (Model Context Protocol) server across their organization. Bloom has built an integration on Anthropic's Claude Compliance API, the interface that lets security platforms monitor Claude activity. The integration deepens Bloom's coverage into every session, file, and configuration change across every user. The Compliance API is available to Claude Enterprise plans and Claude Platform customers, and Bloom provides a setup guide.